**A handover note with only a dated string**

A departing colleague left one line for the new maintainer of a home-renovation advice chat: "try `context-management-2025-06-27`." The service is written in TypeScript and calls `client.messages.create()`. The maintainer does not know what the string is or where it goes.

The string is the beta header for context editing, a Claude API beta feature, meaning one that is available before general release. With the Anthropic TypeScript SDK, two edits enable it. The call moves to the client's `beta` property, and the header is added to the `betas` array:

```typescript
const client = new Anthropic();
const response = await client.beta.messages.create({
  model: "claude-opus-5-6",
  max_tokens: 1024,
  messages: [{ role: "user", content: "Hello, Claude" }],
  betas: ["context-management-2025-06-27"]
});
```

The header's wording differs from the feature's name: it reads "context-management", not "context-editing", and ends with the date `2025-06-27`.